A firmware team for smart thermostats wants an agent that reviews code from its repository, files findings through an issue-tracker connector, and authenticates with a secret supplied as an environment value. On the team's fresh self-hosted Claude Managed Agents server, each of the three setup calls is blocked.

Each call depends on a feature that is off after installation and needs a server setting:

| Blocked operation | Feature to set up |
| --- | --- |
| Saving an agent that names an MCP server | MCP servers |
| Creating a session with a `github_repository` resource | Git repositories |
| Creating an `environment_variable` credential | Environment variable credentials |

Here the connector is an MCP server, the repository is a `github_repository` resource, and the secret is an `environment_variable` credential. The team should set up all three features on the server first, then create the agent, the credential, and the session.